**Q: I left a hill-climbing loop going on my Claude app and came back to find it halted, asking for `--approve-harness`. Did something break?**

That stop is intended. The `/claude-api hillclimb` loop, which changes your app and reruns a fixed eval each round, keeps a list of paths under `harness_paths` in its state file, `_state.json`. When a round's patch touches any path in `_state.json.harness_paths`, the next eval run stops for `--approve-harness`.

Such a round can't run unattended. You should be shown the diff, and the loop waits for your OK before it continues. Review what the patch did to the listed path and decide whether to approve it.